**Q: I'm new to Swift and trying Claude through Apple's Foundation Models framework. When there's no key set up, I'd like to show a screen asking for one instead of a vague failure message. How do I detect that situation?**

Catch `ClaudeError.missingCredential`. The case belongs to the Claude for Foundation Models package (`ClaudeForFoundationModels`, in beta for iOS 27, macOS 27, visionOS 27 and watchOS 27), and your app can respond to it by prompting for an API key:

```swift
do {
  let response = try await session.respond(to: prompt)
  print(response.content)
} catch ClaudeError.missingCredential {
  // Show your API key prompt here.
} catch {
  // Handle other errors.
}
```

One warning applies to keys: `.apiKey` authentication is useful for simulator iteration, but a bundled key can be extracted from a shipping app, so don't release with one.